# Decision guide: closing out a fraud-detection run

After the fraud-detection skill in Anthropic's anthropics/healthcare repository has rendered its files into the run directory (`$FRAUD_OUT_DIR`), its instructions give Claude a few choices to make. These questions settle them.

**Is the run headless or non-interactive, such as an eval, CI or Cowork?** If so, do not try to display the dashboard at all; report the path instead.

**Is this Claude Code Desktop with the preview tool?** Then serve the directory and open it in the side pane:

```bash
npx serve "$FRAUD_OUT_DIR"
```

**Is it a terminal CLI with no preview tool?** Try operating-system openers on `index.html` one after another and stop at the first success: `open` (macOS), `xdg-open` (Linux), `wslview` (WSL), `powershell.exe start` (WSL→Windows fallback), then `cmd.exe /c start` (Windows).

**Did opening or serving fail?** The run carries on and is not treated as failed.

**What goes in the reply?** The ranked referrals, each with NPI, schemes, exposure $ and confidence, plus the total exposure, all taken from the workflow result and copied verbatim wherever numbers are cited. No dollar amount or rule may be added beyond what the deterministic floor, the model-free detection layer, produced.

**Is `meta.disclaimer` set?** If it is, surface it to the user.

**How does the reply end?** Always with this text on a line of its own, which lets downstream graders and tools locate the artifacts:

```
Run directory: <absolute $FRAUD_OUT_DIR>
```

**Should the run feed future detection?** That is optional. The "Close the loop" step uses `PROPOSE-DETECTORS.md` to look through the run for new detector candidates and payer-specific adjudicate-time checks.